**How to write syntax validators in Python for a Claude prompt evaluation**

This procedure builds the code grader for an evaluation of prompts sent to Claude through Amazon Bedrock. A code grader is program code that checks Claude's output for format and syntax. It uses only Python's built-in parsing capabilities.

**1. Write one validator per format.** Each returns 10 when the text parses and 0 when parsing raises an error, with no score in between.

```python
import ast
import json
import re

def validate_json(text):
    try:
        json.loads(text.strip())
        return 10
    except json.JSONDecodeError:
        return 0

def validate_python(text):
    try:
        ast.parse(text.strip())
        return 10
    except SyntaxError:
        return 0

def validate_regex(text):
    try:
        re.compile(text.strip())
        return 10
    except re.error:
        return 0
```

Every function strips the text first, then catches the exception that belongs to its parser. `json.loads()` validates JSON and signals failure with `json.JSONDecodeError`. `ast.parse()` builds a Python abstract syntax tree and fails with `SyntaxError`. `re.compile()` validates a regular expression and fails with `re.error`.

**2. Route each output to the matching validator.** Test cases carry a `format` field that names the expected output type, and `grade_syntax` reads it.

```python
def grade_syntax(output, test_case):
    if test_case["format"] == "json":
        return validate_json(output)
    if test_case["format"] == "python":
        return validate_python(output)
    return validate_regex(output)
```

Only "json" and "python" are tested explicitly. Any other value falls through to `validate_regex`.

**3. Call the grader.** Pass Claude's output and its test case to `grade_syntax(output, test_case)`. The return value, 10 or 0, is the syntax score for that case.